Matching a permission request to its answers in a remote session transcript from Anthropic's Compliance API relies on the identifier they share, `request_id`. Tracing the control event back to its call uses `tool_use_id`, though that `tool_use` block may be absent. The tool's name is in `tool_name`, and for `remote_tool_call` it is the computer's name for the tool, possibly unlike the `tool_use` block's `name`. Any of these is null if unknown or withheld. A duplicate of an earlier event has `replay` true, with null otherwise or when unknown. Control blocks always report `truncated` as false.